**Semgrep plugin: the post-tool hook**

The Semgrep plugin for Claude Code uses a post-tool hook, an automatic step that fires after every file write or edit. When it fires, the hook runs a Semgrep scan on the changed code. The purpose is to catch vulnerabilities before they make it into the codebase. The plugin's marketplace listing describes the result as "a continuous security feedback loop without any manual intervention."